# Review: a support-desk system prompt moving to Claude Opus 5

The change under review points a ticket-handling service on the Claude API at Claude Opus 5 and leaves its system prompt, written for Claude Opus 4.8, as it was. An excerpt of this illustrative prompt:

```text
You handle support tickets.
Verify twice before answering.
Be maximally thorough.
Always reply in one sentence.
Always explain every step in detail.
Write your reasoning in a SCRATCHPAD block first.
```

The comments draw on Anthropic's support-desk evaluation, which used 44 tickets and six system prompts, each adding a single legacy pattern to one clean prompt. The per-pattern figures were therefore measured one pattern at a time.

**Lines 2 and 3 cost money.** On Claude Opus 5, taking out "verify twice" cut a third from the cost per ticket. Taking out "be maximally thorough" saved almost as much. Remove both.

**Lines 4 and 5 contradict each other.** Keep one. Removing contradictory rules restored 7 to 11 points of accuracy on Claude Opus 5.

**Line 6 is a hand-rolled scratchpad**, a reasoning area built into the prompt by hand. Dropping it recovered accuracy in the same 7-to-11-point range on Claude Opus 5.

**Look for a retired thinking setting too.** The excerpt shows none, but if the service still carries one, remove it. That was the third pattern whose removal brought back 7 to 11 points on Claude Opus 5.

**What to expect overall.** Averaged over the six prompts and 44 tickets, the audited versions cost 14% less per ticket on Claude Opus 5 than the unaudited ones and resolved 97% of tickets correctly instead of 92%. That accuracy improvement has a 95% confidence interval of 3 to 8 points.